**Staying on AWS with Claude Opus 4.5 and a token budget for reasoning**

*We're an AWS shop with older code that sets a thinking budget on Opus 4.5. Which AWS routes keep it working until we migrate?*

Two of the three: Amazon Bedrock (bedrock-runtime) and Claude Platform on AWS. Both list Claude Opus 4.5 as available for extended thinking, the Messages API setting of `thinking.type: "enabled"` with `budget_tokens`.

The remaining route, the Amazon Bedrock offering without the bedrock-runtime label, lists just Claude Haiku 4.5 for this feature, so it isn't an option for your Opus 4.5 code. Confirm which Bedrock offering you're on before deploying.

Keeping budget-setting code alive until migration is a valid use of this legacy feature. Finish migrating before you adopt Claude 4.7 or later, since those models answer such requests with a 400 error.